A team lead named Marcus has just merged his group with another one. His original agents keep their leads in Follow Up Boss, the newcomers use kvCORE, and one agent who came from a different firm still has her deals in Lofty. Before he considers any tool for handling leads from a chat, he needs to know whether it covers all three systems.

Zapier for Real Estate, a plugin in the Claude marketplace on claude.com, names exactly these three. According to its listing, it works real estate leads and deals in Follow Up Boss, kvCORE and Lofty. The listing also says that the plugin is for agents, teams and brokerages. Marcus can therefore tick off each system his merged team uses, because every one of them appears by name in the plugin's description.